An MCP app, as Anthropic's `build-mcp-app` skill defines it, is a standard MCP server that also serves UI resources. These resources are interactive components rendered inline in the chat surface. The skill says such an app is built once and runs in Claude, ChatGPT and any other host that implements the apps surface. It calls the UI layer additive, since the server underneath still consists of tools, resources and the same wire protocol.